The identity provider used by an online tutoring marketplace moved to a new login URL. The developer sent just that URL as an update and got `400` with `credential_auth_required`.

The Claude Tag API (beta, Claude Enterprise organizations only) demands the secret whenever an update changes a setting in `auth`, such as `token_endpoint` or `scope`. The same holds when the credential would match requests it didn't before, for instance after adding or replacing a host. For this `oauth2_jwt_bearer` credential, the body of `POST /credentials/{credential_id}` should be:

```json
{"auth": {"type": "oauth2_jwt_bearer", "token_endpoint": "https://login.example.com/oauth2/token", "private_key": "PEM_TEXT"}}
```

Whatever secret is sent overwrites the stored one. The other types need `key` for `gcp_service_account_key`, both `username` and `password` for `basic`, and for `bearer` a `headers` list with every header and its value.